**Grouped by tag, but no project IDs in sight**

A PHP developer groups a Usage and Cost Analytics API report by a project tag (beta), sees tag values, and finds `claudeProjectID` set to `null` in all rows. Nothing is broken: a dimension that the request doesn't group by is left unfilled. The reverse case leaves `tags` (`Tags` in C# and Go) `null` throughout. To get project IDs, also group by the project field, `claude_project_id`, which Java calls `claudeProjectId` and C# and Go call `ClaudeProjectID`.